**I've been treating `reason`, `outcome`, and similar fields in the Claude for M365 diagnostic logs as pure codes. Is that always true?**

Usually, but there are exceptions. On the warning and error records that the add-in sends to a custom OpenTelemetry collector, `reason`, `outcome`, `kind`, `attempts`, `count`, and `cap` add detail to some messages. Most of the time each holds a fixed code or a count, and a few hold a short phrase from the add-in's code. The case to watch is a settings document that the add-in could not read: the `reason` on that record can quote a value taken from the document. A parser that expects only a closed list of codes in `reason` won't cover that case.